# Decision guide: Messages API or Managed Agents for a custom tool

A custom tool is one that the developer defines, and whose results the application sends back to Claude. Claude Platform supports custom tools in two products, the Messages API and Managed Agents. Model choice does not narrow the decision, since custom tools are available on every Claude model. The platform and the integration style are the things to check.

**First, check where the application reaches Claude.**

| Platform | Messages API | Managed Agents |
| --- | --- | --- |
| Claude API | Available | Available |
| Amazon Bedrock | Available | Available |
| Claude Platform on AWS | Available | Available |
| Claude Models on Google Cloud (Anthropic managed) | Available | Available |
| Amazon Bedrock (bedrock-runtime) | Available | Not listed |
| Claude Models on Google Cloud (Google managed) | Available | Not listed |
| Microsoft Foundry | Available | Not listed |

On the last three platforms, build the tool with the Messages API. Amazon Bedrock and Amazon Bedrock (bedrock-runtime) are separate rows, as are the two Google Cloud offerings.

**Second, compare how each product carries a call.**

In the Messages API, the definition goes in the request's `tools` parameter. Calls appear as `tool_use` blocks inside the response. The application returns each result in a `tool_result` block, which travels in the following request.

In Managed Agents, the tool is declared on the agent, with `type` set to `"custom"`. A call reaches the application as an `agent.custom_tool_use` event. For a call that is allowed, the application answers by sending a `user.custom_tool_result` event.

A weather lookup on Microsoft Foundry therefore uses `tools`, `tool_use` and `tool_result`. The same lookup on the Claude API can use those blocks or the pair of Managed Agents events.